Who owns the key decides when most vault writes from sandbox code begin to return 403. Another organization's key is hit in stages from December 14, 2026, while a key from the session's organization is hit starting at a later date. The affected Claude API calls create or update a vault, create an `environment_variable` credential or change its `auth` (`Auth` in C# and Go), do the same for `mcp_oauth` or `static_bearer` without a `refresh` block, or alter a credential in any other way, `metadata` or `display_name` alone included. This is the vault restriction for `limited` cloud sandboxes in Claude Managed Agents (beta).